**I always assumed everything I type into a Claude Code plugin's configuration dialog ends up in settings.json, secrets included. Is that right?**

No. Claude Code splits the answers to a plugin's `userConfig` dialog. Non-sensitive values go into the `pluginConfigs` setting, while sensitive options are kept out of it. On macOS, a sensitive option goes to the macOS Keychain, and if the Keychain rejects the write, Claude Code falls back to the file `~/.claude/.credentials.json`. On a platform that has no supported keychain, that same file, `~/.claude/.credentials.json`, is where sensitive options are stored. So if a sensitive value is missing from `pluginConfigs`, that's the intended behavior.